A help-desk technician at a publishing house gets a ticket from an editor who asks, "Am I in the editorial team's list or not?" He needs to see which sets of people exist and who is inside the relevant one.

Anthropic's Compliance API calls these compliance groups and offers three endpoints:

```
GET /v1/compliance/groups
GET /v1/compliance/groups/{group_id}
GET /v1/compliance/groups/{group_id}/members
```

The first lists the compliance groups, the second gets a single group, and the third lists that group's members. These paths sit directly under `/v1/compliance` and carry no organization placeholder, unlike compliance roles, which are nested under `/v1/compliance/organizations/{org_uuid}`. The technician lists the groups, finds the editorial one, and calls the `/members` path with its `{group_id}` to see whether the editor appears.